The Patient resource in FHIR R4 has no required fields, and all of its elements are optional, according to the resource examples reference of the `fhir-developer` skill in Anthropic's Claude for Healthcare plugin. The skill's sample Patient still fills in `id`, `meta` (with `versionId` and `lastUpdated`), `identifier` (an array of `system`/`value` pairs), `name` (with `family` and a `given` array), `gender` and `birthDate`:

```json
{
  "resourceType": "Patient",
  "id": "example",
  "meta": {"versionId": "1", "lastUpdated": "2024-01-15T10:30:00Z"},
  "identifier": [{"system": "http://hospital.example.org/mrn", "value": "12345"}],
  "name": [{"family": "Smith", "given": ["John"]}],
  "gender": "male",
  "birthDate": "1990-05-15"
}
```